**Don't permission policies already cover this?**

*Our self-hosted Claude Managed Agents have tight permission policies on every tool. I assumed that makes risk detection redundant.*

It doesn't, because a permitted tool call can still be harmful. Permission policies decide whether each tool call may run. Suppose an agent reads a support ticket containing instructions to send your customer list to an outside address. If your policies allow the tool call it uses, nothing blocks the agent. Risk detection, in which Claude reviews agent sessions on your self-hosted server each day, tells you about risky behavior of this kind even though the call was allowed. You can run both controls together.